**A number of tokens versus a level**

There are two ways to tell the Claude API how deeply a model should think. One is a fixed token budget, such as 10000. The other is an effort level, such as `"high"`. The number belongs to extended thinking: it goes in `budget_tokens`, with `thinking.type` set to `"enabled"`. The level belongs to adaptive thinking: it goes in `output_config.effort`, with `thinking.type` set to `"adaptive"`. A migration removes the number and supplies a level. It applies to models that have adaptive thinking, including Claude Opus 4.6 and Claude Sonnet 4.6. Claude Opus 4.5 and Claude Haiku 4.5 have extended thinking only.